**The three API spans to sum for token usage**

`anthropic.model_request`, `anthropic.compaction` and `anthropic.session.outcome_evaluation` are the only API-emitted OpenTelemetry spans to include when totalling Claude API tokens. On each one, add up these attributes:

```text
gen_ai.usage.input_tokens
gen_ai.usage.output_tokens
```

The restriction exists because one request's tokens can be reported on several of its spans. A sum taken over every span therefore counts some tokens more than once.